Unless told otherwise, Claude Code puts both the session ID and the account UUID into the attributes of the OpenTelemetry metrics and events it emits. Each one has its own switch. To leave out the session ID, set `OTEL_METRICS_INCLUDE_SESSION_ID` to `false`. To leave out the account UUID, do the same with `OTEL_METRICS_INCLUDE_ACCOUNT_UUID`. This settings file entry removes only the session ID and keeps the account UUID at its default:

```json
{
  "env": {
    "OTEL_METRICS_INCLUDE_SESSION_ID": "false"
  }
}
```